**I followed an old blog post that adds `files-api-2025-04-14` to every file call. Before I copy that into my Python project, is it still the right way?**

That post describes the beta period. Claude's Files API, which stores files so that Messages API requests can reference them by `file_id`, is out of beta and no longer needs the header. Call `client.files` directly:

```python
import anthropic
from pathlib import Path

client = anthropic.Anthropic()
uploaded = client.files.upload(file=Path("notes.pdf"))
print(f"File ID: {uploaded.id}")
```

Check your installed package first, since this form needs Python SDK 0.124.0 or later. Sending the old header also affects what comes back: those requests receive `expires_at` only when the file has an expiry, while the header-free call returns `None` for a file without one.